**Q: My collector receives spans at `https://gateway.example.com/otlp/v1/traces`. Should I paste that whole address into `endpoint_url` when I create a Claude API telemetry destination?**

Leave off the last part. The Claude API appends the per-signal path `/v1/traces` itself when it delivers, so `endpoint_url` should stop before it. A path prefix such as `/otlp` is allowed, so your body for the beta endpoint `POST /v1/organizations/telemetry_destinations` looks like this:

```json
{
  "endpoint_url": "https://gateway.example.com/otlp",
  "workspaces": {"type": "all"}
}
```

The API then adds `/v1/traces` to that base URL on delivery. The exception is a destination with `traces.endpoint_url` set. That field holds a full traces URL for collectors that take traces on another path, and when it is set the API posts there instead of appending the path.